`providers/cais/new-advisor-example.md` is a file in Anthropic's Claude for Financial Advisors plugin, a set of skills written as plain instructions for Claude Cowork. The file holds the rules for showing a new advisor an example of what CAISey can answer. CAISey is CAIS's assistant. The rules belong to onboarding and take effect once CAIS is connected. A read of CAIS never shows the example.